**Worked example: an empty response, then a finished job**

An application on Claude Platform runs tests through an async tool call, a call that gets a `running` result first and its outcome later. It sends the first running result for job 12, tied to `toolu_01`. Claude's response comes back empty, and the application omits it from `messages`. Then the job finishes.

Because the empty response was dropped, the `user` message holding the first running result is still last, and the outcome belongs in that message. It cannot sit next to the old block, since a message allows only one result for a given call. The application replaces the block:

```json
{
  "role": "user",
  "content": [
    {
      "type": "tool_result",
      "tool_use_id": "toolu_01",
      "content": "Job 12: 227 passed, 1 failed: test_login"
    }
  ]
}
```

"Job 12" is kept so that Claude can identify the work. None of the earlier text about the job still running is kept. The Claude API would accept a combined block, yet in this position such wording can prompt Claude to call its `wait` tool and skip reporting the result.

Had the message also held a result for another job, or the answer to a wait call, those blocks would have stayed as they were. The wait answer tells Claude how that wait ended, even beside a new result. Had the message held nothing for `toolu_01`, the application would simply have added the result.

The edit needs one more step on a message thread. There, a later request has no way to alter an earlier message. The application makes the replacement in its own copy of the conversation and replays that copy in a new thread.